On the wall behind her desk, a freelance bookkeeper has taped a growing list of AI tips gathered from newsletters and friends. The tips overlap, some contradict each other, and she would like a small set of core skills to organize her learning around instead.

The 4D Framework serves that purpose. The Claude Academy course "AI Fluency for small businesses" presents it as the foundation of AI Fluency, which the course defines as using AI efficiently, effectively, ethically and safely. The framework names four competencies at the heart of effective AI collaboration: Delegation, Description, Discernment and Diligence. They pair into two loops. Delegation and Diligence together guide responsible choices about when and how to use AI, while Description and Discernment together drive higher-quality outputs. The bookkeeper meets the four names in the course's first lesson, and the second lesson teaches the framework itself.